**Self-check: four questions on accepting workload authorization grants**

These questions concern an OAuth authorization server that accepts workload authorization grants, the short-lived JWTs Anthropic sends for agents in Claude Managed Agents. The feature is in beta and available by request.

**1. Which two issuer URLs are involved?**
The customer issuer is an Anthropic URL identifying the organization that runs the agents. Your server's issuer is the URL identifying your own authorization server.

**2. A request reaches your token endpoint without a client ID or secret. Is it malformed?**
No, Anthropic sends neither. Expect a POST with content type `application/x-www-form-urlencoded`, `grant_type=urn:ietf:params:oauth:grant-type:jwt-bearer`, the grant in `assertion`, and a `resource` parameter holding the value from your protected resource metadata.

**3. The request has no `scope` parameter. What do you check?**
The parameter might be absent, and the scope check still runs. When `scope` is present, for example as `tickets:read`, confirm that the caller is allowed those scopes. Otherwise, confirm that the caller is allowed your default scope. In both cases, also confirm that `resource` identifies an MCP server this customer is permitted to use.

**4. The signature verifies and the issuer is known. May you issue the token?**
Not yet, because those are two of ten checks and all of them must run first. The full set is:

1. Issuer
2. Signature
3. Type
4. Audience
5. Time
6. Resource
7. Your identifier, `aud_tenant`, if you use it
8. Caller
9. Scope
10. Replay